`"expired"` and `"canceled"` are two of the four values of `result.result.type` in Claude's Message Batches API, alongside `"succeeded"` and `"errored"`. An `"expired"` result means that the request should be resubmitted. A `"canceled"` result marks a request that was canceled. The result's `custom_id` identifies the request in both cases, as this TypeScript SDK loop shows.

```typescript
for await (const result of await client.messages.batches.results(
  messageBatch.id,
)) {
  switch (result.result.type) {
    case "canceled":
      console.log(`[${result.custom_id}] Canceled`);
      break;
    case "expired":
      console.log(`[${result.custom_id}] Expired - resubmit`);
      break;
  }
}
```